**Pipeline specification: two Terraform stages for a new Claude workspace**

This pipeline provisions a workspace on the Claude API and then defines Claude Managed Agents resources inside it, using the beta `anthropics/anthropic` provider. The provider has three kinds of resource types. Stage 1 uses the Organization kind, stage 2 uses the Managed Agents kind, and the third, Managed Agents on Amazon Bedrock, isn't involved. Further types and the data sources are on the Terraform Registry.

**Why two stages.** The provider signs in before it plans, and the credential determines the workspace. A single `terraform apply` therefore can't create a workspace and also manage Managed Agents resources in it. Each stage is its own configuration.

**Stage 1: organization.** It declares:

- `anthropic_workspace`, and `anthropic_workspace_member` for the members
- `anthropic_service_account` for the identity stage 2 will use
- a federation rule (`anthropic_federation_rule`) for the new workspace
- `anthropic_workspace_service_account`, which adds the rule's service account to the workspace and is required when a rule supplies the credential

The Organization kind also offers `anthropic_federation_issuer`, `anthropic_federation_rule_workspace` and `anthropic_external_key`. Stage 1 itself authenticates through a federation rule with the `org:admin` scope, which only the Claude Console can create, targeting a service account whose `organization_role` is `admin`.

**Stage 2: workspace contents.** It runs with a Workload Identity Federation profile based on stage 1's rule, selected with `ANTHROPIC_PROFILE`. Its provider block sets `workspace_id`, so the provider stops if the credential acts in any other workspace.

**Manual alternative.** An engineer at a terminal can run stage 2 without the rule by signing in with `ant auth login --profile <new name> --workspace-id <id>`.